# Troubleshooting: the MCP Filesystem Server does not show up in Claude Desktop

**Symptom.** You added the Filesystem Server, a local Model Context Protocol (MCP) server, to Claude Desktop's configuration, but its tools seem to be missing.

**Look in the right place first.** Click the "Add files, connectors, and more /" indicator at the bottom left of the conversation input box, hover over "Connectors", and click "Manage connectors". Selecting "filesystem" in the connector list displays the server's available tools. If it isn't there, work through the checks below.

**Was the app fully restarted?** Saving the configuration is not enough. Claude Desktop loads the new configuration and starts the MCP server only after you quit it completely and launch it again.

**Did you edit the correct file?** `claude_desktop_config.json` tells Claude Desktop which servers to start at launch and how to connect to them. Its location depends on the operating system:

| System | Path |
|---|---|
| macOS | `~/Library/Application Support/Claude/claude_desktop_config.json` |
| Windows | `%APPDATA%\Claude\claude_desktop_config.json` |
| Linux | `~/.config/Claude/claude_desktop_config.json` |

Check the file's syntax, and confirm that the directory paths in it are valid and absolute rather than relative.

**Is Node.js recent enough?** Like many other MCP servers, this one runs on Node.js, and it requires version 24 or later. Run this in a terminal or command prompt:

```bash
node --version
```

Node.js downloads are at nodejs.org, and the LTS (Long Term Support) release is recommended for stability.

**Is Claude Desktop current?** Click the Claude menu and select "Check for Updates..." to verify that you have the latest version. The macOS, Windows, and Linux versions are downloaded from claude.ai/download.